`anthropic-workspace-id` is one of three things that separate a Claude Platform on AWS request from a first-party Claude API request; the base URL and the authentication method are the other two, and the endpoints are shared. Its value identifies the target workspace. Inference and resource requests must carry it, for example calls to the Messages API, Models API, Files API and Claude Managed Agents endpoints. Admin API requests don't need it.